Reviewing a container's environment, Ingrid notices a variable starting with "DANGEROUSLY" that she never set. She suspects the image is exposing her debugging tool to the whole office.

The variable is `DANGEROUSLY_BIND_ALL_INTERFACES=true`, and the MCP Inspector (v2) Docker image sets it on purpose. Inside a container the Inspector has to bind `0.0.0.0`, or it couldn't be reached through a port published with `-p`. The opt-in applies to the container's interfaces only, not the host's. Whether her office can see the Inspector depends on how she publishes the port. Publishing on loopback keeps it to her machine:

```
-p 127.0.0.1:6274:6274
```

Publishing with a bare `-p 6274:6274` would make it reachable on every host interface. Ingrid should check her publish flag, not remove the variable.